**Q: People keep trying to trick our Claude-powered chatbot into breaking its rules. Is Anthropic's content moderation guide where I fix that?**

No, that problem is covered elsewhere. Anthropic's content moderation guide is about using Claude to moderate user-generated content inside your digital application, such as the comments and posts that your users publish on a social platform. In that setup, Claude is the reviewer of the content.

What you describe is moderating users' interactions with Claude itself. Anthropic treats that as a separate topic, under its guidance titled "Mitigate jailbreaks and prompt injections," so start there. If your product also has a public comment feed that needs screening, the content moderation guide applies to that part.